Dmitri is tuning the wording of a release bot's instructions and starts a fresh session after each small edit, because otherwise the old wording stays in effect. By default, Claude Code records the system prompt on a session's first request and reuses it afterwards.

The Claude Agent SDK for Python can rebuild the prompt on every request instead. Dmitri sets `snapshot` to `False` in the system prompt dict, which may be the `{"type": "preset", ...}` form or the `{"type": "custom", ...}` form:

```python
from claude_agent_sdk import ClaudeAgentOptions

options = ClaudeAgentOptions(
    system_prompt={"type": "custom", "prompt": "You are a release bot.", "snapshot": False}
)
```

This setting requires Claude Code CLI 2.1.257 or later. The default also depends on the version: before CLI 2.1.265, a session with an `append` or custom prompt recorded it only when `snapshot` was True.